# Upgrade checklist: Claude Code variables tied to a version

Some Claude Code environment variables work only from a certain release, and others became unnecessary. Run through these items when you move scripts or settings to a newer version.

- [ ] **Past v2.1.206: delete `CLAUDE_CODE_ENABLE_AUTO_MODE`.** From v2.1.158 through v2.1.206, setting it to `1` was required for auto mode on Amazon Bedrock, Google Cloud's Agent Platform, Microsoft Foundry, and signed-in Claude apps gateway sessions. Auto mode is now available by default on every provider. The variable is still accepted for compatibility with older releases and changes nothing.

- [ ] **v2.1.274 or later: startup timing is available.** `CLAUDE_CODE_EMIT_STARTUP_TIMING=1` puts per-phase startup durations into a `startup_timing` object on the first `init` message. Use it through the Agent SDK, or pass `--print`, `--output-format stream-json`, and `--verbose` together.

- [ ] **v2.1.319 or later: unblock resumed runs.** When you resume with `-p`, a deferred tool call may name a tool that isn't available. Left alone, the call remains pending and your prompt doesn't get through to Claude. `CLAUDE_CODE_DROP_UNAVAILABLE_DEFERRED_TOOL=1` drops the call.

- [ ] **v2.1.361 or later: tool inputs stream by default on the Anthropic API.** `CLAUDE_CODE_ENABLE_FINE_GRAINED_TOOL_STREAMING` governs whether tool inputs stream while Claude generates them. Streaming is also the default for some models on Amazon Bedrock and Google Cloud's Agent Platform, and it is off by default when an `ANTHROPIC_*BASE_URL` variable points at a gateway or proxy. Set the variable to `0` to opt out, and expect that long file writes can look stuck without streaming.

A CI shell on v2.1.319 or later might carry these lines:

```bash
export CLAUDE_CODE_EMIT_STARTUP_TIMING="1"
export CLAUDE_CODE_DROP_UNAVAILABLE_DEFERRED_TOOL="1"
```